While assembling history for a Claude API request, code might copy blocks from Claude's reply into the following `user` message, carrying a thinking block along. A `user` message can't hold one. The block has to return to the assistant message it came from. You can recognize this mistake by a 400 `invalid_request_error` with the text "thinking blocks may only be in `assistant` messages".